An admin who finishes an AWS CLI request for Amazon Bedrock zero data retention (ZDR), which you plan to offer to your customers, needs four things from you. Three are the ID of the AWS account, the Anthropic organization they should sign in to, and the steps for linking the account and accepting the terms. The fourth lasts one hour and must be shared as a secret: a Verification Portal link containing the application token from the CLI response.

```text
https://portal.anthropic.com/partner-login/aws#applicationToken=<application token>
```